**Modifying video frames with `VideoProcessor`**

The Zoom Video SDK for Web, a library for building custom video applications in the browser, includes a class named `VideoProcessor`. With it, a developer can intercept video frames and modify them before they are transmitted. The SDK reference in the partner-built Zoom plugin for Claude (anthropics/knowledge-work-plugins) presents the class as the tool for custom overlays, effects, face detection and more.

Four steps make up the approach. The developer creates a video processor worker, extends the `VideoProcessor` class, implements `processFrame()` to modify each frame, and outputs the result to an `OffscreenCanvas`. The basic example lives in a file named `video-processor-worker.js`:

```javascript
class MyVideoProcessor extends VideoProcessor {
  constructor(port, options) {
    super(port, options);
  }

  processFrame(input, output) {
    const ctx = output.getContext('2d');
    ctx.drawImage(input, 0, 0);
    ctx.fillStyle = 'white';
    ctx.font = '24px Arial';
    ctx.fillText('Live', 20, 40);
    return true;
  }
}
```

The constructor receives `port` and `options` and hands both to the parent class through `super(port, options)`. Inside `processFrame()`, the method takes a 2D drawing context from `output`, draws the original frame at position 0, 0, adds an overlay and returns `true`. Here the overlay is the word "Live" in white 24px Arial.

Five use cases appear in the reference. Face detection covers bounding boxes and landmarks, and AR effects cover glasses, hats and masks. Beauty filters include skin smoothing and color correction, while overlays include text, logos and watermarks. Real-time translation combines OCR with a translation overlay.